**Do I have to stitch Managed Agents preview fragments together myself, or does the SDK do it?**

Either route works. Every SDK that supports event deltas, the live text previews in Claude Managed Agents (beta), includes an accumulator helper that handles the bookkeeping for `index`, the content block a fragment extends. In C# and Go the field is `Index`. The Python helper is `accumulate_managed_agents_event`.

When you need custom bookkeeping, a manual pattern works in every language, applied to the generated event types. Hold preview text in a temporary map keyed by `(event_id, index)`, treat the buffered event, such as the completed `agent.message`, as the record, and reconcile the two for each model request.